**Releasing an attached encryption key from Terraform management**

Once an encryption key is attached to a Claude workspace, the attachment can't be reversed, and archiving the workspace doesn't free the key. The Anthropic Terraform provider can delete a key configuration only if no workspace, archived or not, uses it. For a key in use, the way out is a `removed` block with `lifecycle { destroy = false }`, which ends Terraform's management of the key. The resource that follows these rules is `anthropic_external_key`.